**What `messages.3.clear_at: Extra inputs are not permitted` signals**

`messages.3.clear_at: Extra inputs are not permitted` is the Claude Messages API's response to a `clear_at` field sent without its beta header, `mid-conversation-system-clear-at-2026-08-21`. Send that value in the `anthropic-beta` header. The exception is the InvokeModel API on Amazon Bedrock (`bedrock-runtime`), which takes it in the `anthropic_beta` array of the request body. The Python SDK passes it through `betas`:

```python
client = anthropic.Anthropic()

response = client.beta.messages.create(
    model="claude-opus-5-6",
    max_tokens=4096,
    messages=[
        {"role": "user", "content": "Summarize the incident."},
        {"role": "system", "clear_at": "next_user_message", "content": "Use three bullets."},
    ],
    betas=["mid-conversation-system-clear-at-2026-08-21"],
)
```